`scim_group_ids`, `scope_attribute` and `scope_attribute_values` describe the directory scope of a Smart Report (an aggregate usage analysis) on the `claude_insights_report_triggered` activity, returned by the Claude Compliance API at `GET /v1/compliance/activities`. `scim_group_ids` lists the directory groups the report was scoped to and is empty when the report covers the whole organization. `scope_attribute` names the directory attribute, "department" or "cost_center", and is unset when the report is not attribute-scoped. `scope_attribute_values` holds the selected values of that attribute as customer directory text, and is empty when the report is not attribute-scoped.